`period` is the field of a `SpendLimit` object, in the Claude platform's organization API, that sets the length of the window over which the spend limit resets. Its type is `SpendLimitPeriod`, which allows three values:

```
SpendLimitPeriod = "daily" or "monthly" or "weekly"
```

The limit's `amount` caps spend within each period, so a limit whose `period` is `"weekly"` caps the spend of each weekly window.